**Q: After we absorb a specialist, the main agent can change records it couldn't touch before, and it takes over that specialist's longer conversations. How are those risks tested?**

Both appear in the break map of Anthropic's single-agent-loop-kit skill, and both can follow a fold (turning a subagent into a skill and tools in the main agent) or a merge of subagents. For an "unwanted write", where the main agent can now change things only a specialist could, every task lists the writes it expects and the grader fails any other write. The `compare.py` script also lists tasks whose writes changed. For a "lost thread", where a specialist carried a conversation over several turns, the eval needs a multi-turn task in each domain that takes more than one turn, graded at the end.